The `limit` parameter controls page size on the Claude Code Analytics API, the Admin API endpoint that reports daily Claude Code usage for an organization. It is an optional integer that sets how many records come back in one page. Leaving it out gives the default of 20, and the largest allowed value is 1000. This request asks for pages of 100 records:

```bash
curl "https://api.anthropic.com/v1/organizations/usage_report/claude_code?\
starting_at=2025-09-08&\
limit=100" \
  -H "anthropic-version: 2026-10-21" \
  -H "x-api-key: $ANTHROPIC_ADMIN_KEY"
```